An hour ago, a QA engineer had Claude Code start a lengthy test build on a connected server. She keeps opening the server's dashboard to learn whether it is done.

The transcript will tell her. Her build is an MCP task, a long job run by a Model Context Protocol (MCP) server itself, which needs Claude Code v2.1.304 or later. When the task ends, Claude Code prints a line like this:

```text
MCP task <server task id> (<server>/<tool>) completed.
```

After it appears, she asks Claude for the result, for example "What did the build return?"

A subagent behaves differently. When a subagent's call turns into an MCP task in a terminal session, that subagent waits for the result.